To measure downtime, a developer at a crossword-puzzle subscription app counts the "bucket broken" messages from Anthropic, one message per bad day. After a four-day problem, the counter reads 1.

The counter misreads how `external_storage.failed` works. This organization webhook event (Claude API beta, header `webhooks-2026-10-07`) is sent when a customer-owned storage bucket fails Anthropic's daily check. While the bucket keeps failing, later checks don't send it again.

Pairing failures with recoveries isn't dependable either, because either event can be missed. The app might get `external_storage.failed` twice in a row, or `external_storage.recovered` with no failure before it. The handler should accept any sequence and read the bucket's status after each event, using an Admin API key or an `org:admin` token:

```http
GET /v1/organizations/external_storage/{external_storage_id}
anthropic-beta: efs-2026-10-01
```

`status.healthy` there reports the latest check that reached a result.